A large file can be refused on claude.ai even though the organization's AI security server never got a request about it. It can also go through unchecked, if shadow mode applies, if the upload is outside the rollout percentage, or if **Allow with no check** is chosen. Both results come from the organization's size limit for file checks, an Inference hooks beta for Claude Enterprise. Covered files over that limit produce no file frame (the request to the server), and refusal is the default.